**Reference: The 15 Tools of the Trainual Plugin for Claude**

The Trainual plugin, listed on the Claude marketplace, connects Trainual to Claude for searching a company's training, operations, and performance data. Its listing names 15 tools, which are the named operations that the plugin makes available to Claude:

```
fetch_curriculum_assignments
fetch_curriculums
fetch_goals
fetch_groups
fetch_meeting_items
fetch_meeting_transcripts
fetch_meetings
fetch_profile_documents
fetch_responsibilities
fetch_scorecards
fetch_softwares
fetch_update_assignments
fetch_update_templates
fetch_users
search_content
```

Fourteen of the names begin with `fetch_`, and the one exception is `search_content`. Several names share a word:

- Curriculum appears in two: `fetch_curriculums` and `fetch_curriculum_assignments`.
- Meeting appears in three: `fetch_meetings`, `fetch_meeting_items`, and `fetch_meeting_transcripts`.
- Update appears in two: `fetch_update_assignments` and `fetch_update_templates`.

The remaining seven `fetch_` tools are `fetch_goals`, `fetch_groups`, `fetch_profile_documents`, `fetch_responsibilities`, `fetch_scorecards`, `fetch_softwares`, and `fetch_users`.

Alongside the tool names, the marketplace listing describes the plugin's uses in plain language. Users can pull goals, scorecards, meetings, and team updates. They can also look up feedback, review cycles, and growth areas. The listing gives the tools by name only and does not assign each use to a particular tool.

Access follows the user's Trainual permissions. What a person can retrieve about goals, meetings, or feedback through the plugin is bounded by what those permissions allow.